**Comparison: `form-generation` and `/draft` in the `legal-clinic` plugin**

Anthropic's GitHub repository anthropics/claude-for-legal includes a plugin for law school clinics, `legal-clinic`, titled Claude for Law School Clinics. Someone browsing its skill files will find two that relate to filling in forms. Only one of them still does that work.

| | `form-generation` | draft skill (`/draft`) |
|---|---|---|
| Status | Deprecated | The replacement that users are told to run |
| Role | Redirect kept for migration | First-draft generation for all clinic documents |
| Location | `skills/form-generation/SKILL.md` | `skills/draft/`, with the full workflow in `skills/draft/SKILL.md` |
| Invocation | Frontmatter sets `user-invocable: false` | `/draft [document type]` |

The change dates from the plugin's v2 rebuild, when `form-generation` was folded into the draft skill. The old file's frontmatter, the metadata block that opens it, records both the deprecation and the reason the file still exists:

```yaml
---
name: form-generation
description: >
  Reference: DEPRECATED — use `/draft` instead. This skill has been folded into
  the draft skill, which handles practice-area document generation including
  form population. Kept as a redirect for migration.
user-invocable: false
---
```

Below that block, the file is headed "[DEPRECATED] Form Generation → see `/draft`", and it gives one instruction in bold: "Use `/draft [document type]` instead."

Form population is now one part of the wider job that `/draft` does. Asylum applications, eviction answers and protective order petitions are named as examples of the forms it covers, and the list is not exhaustive. Its drafts draw on templates for each practice area, and their formatting is jurisdiction-aware. A clinic student who needs a protective order petition, for instance, runs `/draft` with that document type and consults `skills/draft/SKILL.md` for the steps.